**HTTP 401, 403 and 400 in MCP authorization**

Three HTTP status codes cover authorization errors in the Model Context Protocol (MCP) authorization specification, version 2026-07-28, for HTTP-based transports. Servers MUST return the appropriate one. 401 Unauthorized indicates that authorization is required or the token is invalid. 403 Forbidden indicates invalid scopes or insufficient permissions. 400 Bad Request indicates a malformed authorization request.